Say an agent in Claude Managed Agents (beta) is supposed to summarize a report that is already uploaded with the Files API. Mounting that report in the session happens at session creation, by listing it among the session's resources. C# code adds one `BetaManagedAgentsFileResourceParams`, with `FileID` set to the uploaded file's ID (`meta.ID` below), to the `Resources` property of the `client.Beta.Sessions.Create` request.

```csharp
Resources = [new BetaManagedAgentsFileResourceParams { FileID = meta.ID }],
```